**Records, notes and users compared: tool coverage in the Zoho CRM MCP server**

The Claude marketplace carries a Zoho CRM entry, subtitled "MCP Server for Zoho CRM Workflows", that can be added to Claude. According to the listing, it uses MCP to automate Zoho CRM leads, deals and contacts using actions. Its tools, the named operations that the server provides, do not cover every kind of object in the same way. Records, notes and users show the differences.

| Operation | Records | Notes | Users |
|---|---|---|---|
| Find or read | Search_Records, Get_Records, Get_Record, executeCOQLQuery | none listed | Get_Users, Get_User |
| Create | Create_Records | Create_Notes | none listed |
| Update | Update_Record, Update_Records | Update_Notes | Update_Users, Update_User |
| Upsert | Upsert_Records | none listed | none listed |
| Delete | Delete_Record, Delete_Records | Delete_Notes | none listed |

Records have the widest coverage, with ten tools: four for finding and reading and six for making changes. They are the only one of the three object types with a tool in every row, and the only one with an upsert tool.

Notes have three tools, one each for creating, updating and deleting. All three names are plural, and no tool name on the list pairs "Get" or "Search" with notes.

Users have four tools, arranged as two pairs. Get_Users and Get_User form the reading pair, while Update_Users and Update_User form the updating pair. The listing names no tool for creating or deleting a user.

Singular and plural versions exist side by side for getting, updating and deleting records. Create_Records, Upsert_Records and Search_Records appear in the plural only.